**`Couldn't start Claude Code on <host>` and the host's settings file**

When Claude Desktop's card `Couldn't start Claude Code on <host>` reads "Send the details to your IT team so they can fix the settings file on `<host>`", the problem is `/etc/claude-desktop-ssh/settings.json` on the SSH host. The remote server starts no new engines until that file and the folders above it meet the conditions for setting the time limit on the host. Don't run `chown` or `chmod` on the existing file, even where the details suggest it, because an account that has it open can still write to it.